A travel booking company has four services that need Claude through the company's AWS account: a Python itinerary generator, a TypeScript web backend, a C# call-center tool and a Go notification worker. The team is about to write its own request-signing helper for each one.

The client SDK already supports Claude in Amazon Bedrock, which serves the Messages API on the `bedrock-mantle` endpoint. Support comes through a Bedrock-specific package or module, and the install command depends on the language.

```bash
# Python
pip install -U "anthropic[bedrock]"

# TypeScript
npm install @anthropic-ai/bedrock-sdk

# C#
dotnet add package Anthropic.Bedrock

# Go
go get github.com/anthropics/anthropic-sdk-go/v2/bedrock
```

Python uses the `bedrock` extra of the `anthropic` package. TypeScript and C# each have a dedicated package, `@anthropic-ai/bedrock-sdk` and `Anthropic.Bedrock`. Go fetches the `bedrock` path under `anthropic-sdk-go/v2`.